**Should the workspace be in the base URL when I call usage or rate limit endpoints?**

*I'm writing an admin script for Claude Models on Google Cloud (Anthropic managed). I figured every request would share one base URL with my workspace in it. Is that right for reading usage and rate limits too?*

No, those calls take the form of the base URL that leaves the workspace out. On Claude Models on Google Cloud (Anthropic managed), use the base URL without the workspace for all of these:

- The workspace endpoints
- The usage endpoints
- The cost endpoints
- The rate limit endpoints
- The Activity Feed
- The Safety Cases API (beta)

The workspace endpoints are easy to get wrong because of their name, but they belong on this list as well. Configure your admin script with the workspace-free base URL for these requests.